# After the money runs out: inspecting a session that hit its budget

Suppose a Claude Managed Agents multiagent session (beta header `managed-agents-2026-04-01`) was given a session budget of "2000". The amount is in cents, so the cap is $20. That cap belongs to the session as a whole: no agent has a private allowance, each session thread's cost is priced at the model serving it, and the threads pause independently as the cap is reached.

To see where each agent stands, list the threads with the Python SDK:

```python
for thread in client.beta.sessions.threads.list(session.id):
    agent = thread.agent
    label = agent.type if agent.type == "advisor" else agent.name
    print(f"[{label}] {thread.status}")
```

One printed line is the primary thread, the entry whose `parent_thread_id` is `None` (`null` in the API). All remaining lines are child threads.

A shutdown script might now send `user.interrupt` to each listed child through `session_thread_id`. Two outcomes deserve attention:

- A child that is idle with stop reason `budget_reached` is unaffected. The same holds for one idle with `end_turn`.
- A thread that has terminated makes the request fail with a 400 error, so the script should skip such threads or handle that response.

Reaching the cap does not remove the record of the work. A session is a stateful resource whose transcript remains until you delete it, so discarding the transcript is a separate step for you to take. Managed Agents is not eligible for zero data retention (ZDR), except when self-hosted under Legacy ZDR.